File previews in the Claude chat display only the basic structure of the Excel and PowerPoint files that Claude generates. They miss details such as working formulas, conditional formatting with color scales, frozen header rows and the selected typography. To see the full quality of a dashboard or deck, and to continue editing it with complete fidelity, download the actual file and open it.